Survey respondents told a fitness-app founder that they love the workout history screen, but her analytics show that almost nobody opens it. She is tempted to discard one result as wrong.

In Anthropic's product-management plugin, the synthesize-research skill says that quantitative and qualitative sources may tell different stories, and that "This is signal, not error." It tells Claude to make three checks:

- whether the disagreement comes from different populations being measured;
- whether stated preferences (from a survey) differ from actual behavior (in analytics);
- whether the quantitative question captured what it was meant to capture.

After those checks, the skill's instruction is to report the disagreement honestly and investigate further rather than choose one source. For the founder, the write-up would state both results, and the next step would be more investigation instead of picking a winner.